**Q: Rubyist here, chatting with a Java colleague about whose Anthropic SDK matured first. He says Java, and I say they landed about the same time. Who's right?**

Your colleague wins. Anthropic's Java SDK moved from beta to its first stable release on March 31, 2025. The Ruby SDK had not even launched at that point: it appeared in beta on April 9, 2025, nine days later.

Ruby then moved quickly. Its first stable release came on May 21, 2025, six weeks after the beta launch. That still put Ruby's stable release about seven weeks behind Java's. The repositories are https://github.com/anthropics/anthropic-sdk-java and https://github.com/anthropics/anthropic-sdk-ruby.